The first host is where the certificate authority (CA) fingerprint gets printed once a Docker Compose install of a Claude Enterprise MCP tunnel has added hosts. Open the deployment directory on that host and run the command there, on release 3.0.0 or later:

```bash
sudo cat data/ca.crt | openssl x509 -noout -fingerprint -sha256 | cut -d= -f2 | tr -d : | tr A-F a-f
```

An install with your own server certificate uses a separate command instead.